Bookings at a chain of fitness studios climb in January, and the regional analyst cannot say whether the business is growing or the calendar is repeating itself. The statistical-analysis skill in Anthropic's Data Analyst plugin has a procedure for detecting seasonality, meaning periodic patterns in a series. Visual inspection comes first: plot the raw time series. Next, compute day-of-week averages to see whether there is a clear weekly pattern. Then compute month-of-year averages to see whether there is an annual cycle. The last step is a rule for comparing periods, which is to always use year-over-year (YoY) or same-period comparisons so that trend is not conflated with seasonality. Following it, the analyst sets this January against last January instead of against December.